**Eligibility rules for non-promptable offerings: EFS and ZDR**

A non-promptable offering, one whose product reliably limits the instructions to Claude, the output, or both, has eligibility rules that depend on what you offer and where. For Enterprise Frontier Safeguards (EFS) on Claude Platform, all of the offering's end customers (your own customers) can be served. Eligibility is required only of those who store their own safety data and review their own Safety Cases. For zero data retention (ZDR, on certain models), ask your account team how the eligibility check applies.